`tools`, the Claude API request parameter that holds tool names, descriptions and schemas, counts toward billable input tokens. Two content block types also add tokens once tools are in use. `tool_use` blocks are counted where they appear in responses and again where they appear in requests. `tool_result` blocks are counted in requests. These amounts are separate from the tool-enabling system prompt that the API includes automatically when tools are provided.